**Q: Does a section need to pass every check before Brand Voice calls it High confidence?**

No. Tribe AI's Brand Voice plugin for Claude Cowork rates a generated brand guideline section High, meaning well-supported and actionable, once it meets at least 3 of five criteria:

- 3+ corroborating sources
- explicit guidance found in at least one source classed as AUTHORITATIVE
- consistency across document analysis and conversation analysis
- specific, actionable instructions rather than vague principles
- no unresolved conflicts

The plugin's own example is the voice attribute "Confident but not arrogant", which appears in the official style guide, shows up in email templates, and matches patterns in top performer calls.